**Q: Two jobs on the Claude API: (a) total refunds by region from a huge CSV, (b) reword a memo. Same handling for both files?**

No. Job (a) suits the Files API plus code execution: mount the CSV, let Claude compute the totals in the sandbox, and only the answer enters the context instead of every row. Job (b) has nothing to extract or compute, so the sandbox round-trip would only add tokens. Keep that memo in the prompt. The sandbox also carries its own charge, since container time bills hourly beyond a free allowance. The deciding question is whether code can reduce a large table or artifact to a small result. When it can, the pattern lowers input tokens, and when it can't, it raises cost.